# Three alternative paths in the geometry estimate contract, compared

The geometry estimate contract belongs to the claude-for-manufacturing plugin in Anthropic's claude-plugins-official repository. It describes a part as the plant would make it, so that the `quote-build` skill can derive hours. Its main worked example uses path C2, a model built from a drawing. Three other paths change only some of the fields.

| | Path B | Path A | Path C1 (read without CAD) |
|---|---|---|---|
| Input | A different prior part's model | Text specs, no drawing | A STEP file |
| `model.origin` | `adapted_from_prior` | `built_from_text` | `customer_step` |
| `drawing_revision_priced_to` | Not among the changed fields | `null` | `null` |
| Distinctive fields | `base_model_ref` names the source model | Features carry `reading_basis: from_text` | `cad_backend: none`, `document_integrity.result: not_applicable` |

**Path B** adapts the earlier model and saves the result as a new one. In the contract's sample, `base_model_ref` records that the prior version was read again after the run, and a question asks the estimator to confirm the changed dimension while stating that the prior model was untouched.

**Path A** supports a ROM only, meaning an estimate that is not a firm quote. Anything missing from the text, such as a tolerance nobody stated, is listed in `unreadables`, since a firm price depends on it.

**Path C1** without CAD carries the integrity detail "STEP read as text without CAD (unverified)".

The revision field matters downstream. If `drawing_revision_priced_to` differs from the `revision` on the intake form line (the customer inquiry line being estimated), `quote-build` blocks. The estimate was built to another revision, so the work goes back to step 7 of `rfq-to-quote`, the design step.